**Does the `model` block of a claude-for-manufacturing geometry estimate only point to the CAD file, or does it check the model too?**

It does both. In the worked example (sample data) of the geometry estimate contract in Anthropic's claude-for-manufacturing plugin, `model` holds `origin`, `document_ref`, `base_model_ref`, `cad_backend`, `generated_at`, `document_integrity` and `model_checks`. The last of these makes two comparisons: the model's bounding box against the drawing's dimensions, and the model's volume against a hand calculation.

```yaml
model_checks:
  bounding_box: "2.000 x 1.250 x 0.750 in (model) vs 2.000 x 1.250 x 0.750 in (drawing)"
  volume: "1.687 in3 (model) vs 1.688 in3 (hand calc: block 1.875, less bore 0.147, less four corner fillets 0.040)"
```

For this sample part the bounding boxes match exactly, and the volumes differ by 0.001 in3.